Tracing the prompt assembly path is step one when prompt caching is added to, or optimized in, existing Claude API code. It means locating the places where `system`, `tools` and `messages` are constructed and identifying every input that flows into them. The resulting list feeds the next step, in which each input is classified by stability: never changing, per session, per turn or per request.